`MessageBatch` is the object that the Cancel a Message Batch endpoint of the Claude API returns. An example 200 response holds ten fields: `id`, five timestamps, `processing_status`, `request_counts`, `results_url`, and `type` with the value `"message_batch"`.

```json
{
  "id": "msgbatch_013Zva2CMHLNnXjNJJKqJ2EF",
  "archived_at": "2024-08-20T18:37:24.100435Z",
  "cancel_initiated_at": "2024-08-20T18:37:24.100435Z",
  "created_at": "2024-08-20T18:37:24.100435Z",
  "ended_at": "2024-08-20T18:37:24.100435Z",
  "expires_at": "2024-08-20T18:37:24.100435Z",
  "processing_status": "in_progress",
  "request_counts": {
    "canceled": 10,
    "errored": 30,
    "expired": 10,
    "processing": 100,
    "succeeded": 50
  },
  "results_url": "https://api.anthropic.com/v1/messages/batches/msgbatch_013Zva2CMHLNnXjNJJKqJ2EF/results",
  "type": "message_batch"
}
```

The timestamp fields are `archived_at`, `cancel_initiated_at`, `created_at`, `ended_at` and `expires_at`.